Every Claude Mythos model is missing from the programmatic tool calling list of one platform. Programmatic tool calling is the Messages API feature where code written by Claude makes the tool calls inside a container. Without Mythos, that platform is left with Fable, Opus, Sonnet, and Haiku models, 15 in all, against 18 or 19 elsewhere. The platform with this shortest list is Claude Platform on AWS.